**Design note: turning one retro into a standing process with Claude Cowork**

*Goal.* After Claude Cowork has drafted one sprint retro and on-call handoff, the same work should run every cycle, with the team's standards, without occupying the TPM's Friday afternoon.

*Persistent context.* Create a project from the retro working folder. The project carries the team's definition of "shipped" and its discussion-prompt style from one cycle to the next.

*A customized skill.* The Engineering plugin's `/tech-debt` skill, which drafts the retro, is a starting point. It can be edited with the team's own practices, or the work done in a task can be saved as a new skill. One prompt covers either route:

```
Make what we've done in this task so far into a skill, or edit the /tech-debt skill with my feedback.
```

*A schedule.* Recurring jobs in Cowork are scheduled tasks. They are created by asking Claude to set one up or by opening Scheduled in the sidebar. This request runs the retro skill together with `/standup`, the plugin's handoff skill:

```
Set up a scheduled task for every Friday at 3pm: run /tech-debt on the cycle that just closed and /standup on the last two weeks, write both to Platform/retros/<sprint>/, and post the handoff to #oncall-platform.
```

*Distribution.* Once customized, `/tech-debt` knows the team's tracker, its channels, its template, and what counts as a theme versus a status update. Sharing it with teammates lets every squad run the same retro prep, and on-call handoffs then read the same way across the organization.